The developer of a production planner for community theaters trims long Claude Fable 5.1 conversations in her own server code. After each trim, the assistant asks the director again for the stage size and redrafts a rehearsal calendar it had already finished.

Her trimming step is client-side compaction: the application has the model summarize the transcript and continues from that summary. The recommended summarization prompt for Claude Fable 5.1 opens like this:

```text
Summarize the transcript inside <summary></summary> tags. Include relevant information in the summary such that this conversation will be continued by a new context window without needing to redo work or be reprovided with relevant constraints or context.
```

The second sentence sets the standard that her current summaries miss. A fresh context window must be able to pick up the conversation with no repeated work, and without anyone supplying the constraints or context a second time. The rest of the prompt lists six kinds of content to preserve.